**We use Claude Platform on AWS. Can I cancel a dream with the same bearer-token curl call as on api.anthropic.com?**

The AWS call differs: it uses a regional host and is signed with AWS credentials through curl's `--aws-sigv4` option. To stop a `pending` or `running` dream (an asynchronous job that reorganizes a memory store), run:

```bash
curl https://aws-external-anthropic.$AWS_REGION.api.aws/v1/dreams/$DREAM_ID/cancel \
    -X POST \
    -H 'anthropic-version: 2026-10-21' \
    -H 'anthropic-beta: dreaming-2026-04-21' \
    --aws-sigv4 "aws:amz:$AWS_REGION:aws-external-anthropic" \
    --user "$AWS_ACCESS_KEY_ID:$AWS_SECRET_ACCESS_KEY" \
    -H "x-amz-security-token: $AWS_SESSION_TOKEN" \
    -H "anthropic-workspace-id: $ANTHROPIC_AWS_WORKSPACE_ID"
```

The `--user` option carries the access key ID and secret key, `x-amz-security-token` carries the session token, and `anthropic-workspace-id` names your workspace. Your region appears in both the host and the signing string. The Dreams API is in research preview, so its shapes may change.